**Filling in `YOUR_CLIENT_ASSERTION_JWT`**

Some Linked billing samples (beta, Claude API) that call `auth.claude.com` contain the placeholder `YOUR_CLIENT_ASSERTION_JWT`. The value to put there is a JWT obtained from the developer's own identity provider and made out for the OAuth app's **Expected audience**. Other samples fetch the same kind of token from the file named in `CLIENT_ASSERTION_FILE`, opening it for every request since the token inside rotates. That JWT is known as the client assertion.